**Cloverleaf in the Claude marketplace**

Cloverleaf is listed in the Claude marketplace as an integration that brings Cloverleaf's personality insights into Claude. Its stated aim is to help users understand how they and their colleagues work together. Cloverleaf describes the coaching a user receives through it as "grounded in real assessment data, not generic advice." The data in question comes from personality and strengths assessments that the user's team has already completed in Cloverleaf.